The infringement-triage skill of the ip-legal plugin, in Anthropic's claude-for-legal repository, includes a handoff to the plugin's takedown skill. It applies when the triage points toward an assertion that the practice profile's posture supports, the triage mode is copyright, and the accused material is hosted content. Under those conditions Claude is told to make this offer:

> Want me to prepare a DMCA takedown? Run `/ip-legal:takedown`.